**When an MCP Working Group comes to an end**

Finishing every planned deliverable, or going a sustained period without active work, leads to the retirement of a Model Context Protocol (MCP) Working Group. A group can also be wound down by proposal: its Lead or a Core Maintainer puts retirement forward with reasons, and the proposal needs the approval of a Core Maintainer or Lead Maintainer. All of these routes belong to the lifecycle rules in SEP-2149 (MCP Group Governance and Charter Template), a Specification Enhancement Proposal created 2025-01-15 with Final status.